When a Zoom integration receives webhook events, it needs a secret for validating their signatures. Zoom Marketplace shows that secret as the Secret Token under Event Subscriptions. According to the Zoom plugin for Claude, in the REST API environment variables reference published in Anthropic's knowledge-work-plugins repository, the token goes in the `.env` key `ZOOM_WEBHOOK_SECRET`. An integration that receives no events is not required to set it.